**Stratified sample review for large Claude eval sets**

A stratified sample is a subset of cases drawn across the different groups in a dataset. It is the review method for a Claude app eval with a big input set. Once a set runs well past a hundred cases, the app owner will not actually read them all, and approving unread inputs defeats the purpose of the approval. The owner reads the stratified sample instead, and programmatic checks cover the remaining cases.